**Q: I'm new to this. Why does the MCP Tasks Extension make servers wait before confirming a new task? Doesn't that just slow everything down?**

It can add latency, and SEP-2663 (the MCP Tasks Extension proposal, created 2026-04-27) accepts that cost for distributed systems that did not already work this way. Task creation is strongly consistent, meaning the task is findable by the time the client receives its handle. Without that guarantee, a client could not tell whether a task had been silently dropped or just didn't exist yet, and it would have to send speculative `tasks/get` requests to find out.

The rule keeps clients simpler and removes a source of undefined behavior. It also matches long-running operation APIs generally, where an acknowledged operation is typically findable through the polling endpoint. SEP-2663 is a Final historical record, and the current MCP specification is authoritative.